**Q: I'm a first-year grad student. Am I right that the bio-research plugin's risk assessment skill wants me to argue against my own idea instead of collecting support for it?**

Yes. One of its key principles is "Try to Convince Yourself You're Wrong," because the aim is critical evaluation and not confirmation bias. Two neighboring principles in Anthropic's skill push the same way. "Ignore Everything But Key Risk Points" tells you not to be distracted by easy tasks, since the high-risk assumptions aren't going away. "Early and Often" tells you to design go/no-go experiments at the earliest feasible moment. A go/no-go experiment is a direct test of a risky assumption whose result tells you whether to proceed, pivot or stop.